**Cost memo: three things that move the bill for an advisor-equipped coding agent**

This memo concerns the beta advisor tool (`advisor_20260301`) in the Claude Messages API. With it, a lower-cost executor model consults a higher-intelligence advisor model, whose tokens are billed at the advisor's own rates.

**1. The pre-flight count omits the advisor.** Token counting on a request with the advisor tool reports only the input tokens of the executor's first iteration. To approximate the advisor's input, count the same messages again under the advisor's model name. In Python:

```python
client.beta.messages.count_tokens(
    model="claude-opus-5-6",
    messages=messages,
)
```

The result is a rough estimate.

**2. Context editing can defeat the advisor's cache.** Advisor-side caching, enabled with `caching` on the tool definition, relies on a stable transcript prefix. The `clear_thinking` edit with any `keep` value except `"all"` shifts that transcript each turn and produces cache misses. The penalty is cost alone, and the advice is no worse. With thinking on and no explicit setting, Opus models before Claude Opus 4.5, Sonnet models before Claude Sonnet 4.6 and Haiku models through Claude Haiku 4.5 default to keeping one thinking turn, which triggers the misses. Setting `keep: "all"` avoids them. The other edit, `clear_tool_uses`, is not fully compatible with advisor tool blocks.

**3. Timing decides whether advice pays for itself.** On coding and agent tasks, the advisor gives higher intelligence at similar cost when it cuts the total number of tool calls and shortens the conversation. The first useful moment is early, once a few exploratory reads are in the transcript. The second, for difficult tasks, comes at the end, when file writes and test outputs are there for the advisor to read.